**`Pane`, `AbovePrompt` and `BesidePrompt` in Claude Code**

`Pane`, `AbovePrompt` and `BesidePrompt` are three render sites, the places where a Claude Code mod can draw through a `ui.render` hook. They correspond to the pane, the band above the prompt, and the space beside the prompt. All three are empty until a mod fills them. `BesidePrompt` needs Claude Code v2.1.331 or later and, in the terminal, fullscreen rendering. Apart from these sites, a mod can place a row of its own in the transcript.